Before connecting his calendar to Claude, the manager of a small bicycle repair shop wants to know exactly which operations the connection offers. He schedules repairs and supplier deliveries in Fantastical for Mac, and his question is whether Claude could only look at the schedule or also change it.

The Claude marketplace listing for the Fantastical plugin answers this by naming its five tools:

- `queryCalendars`
- `queryCalendarItems`
- `createCalendarItem`
- `deleteCalendarItem`
- `modifyCalendarItem`

Two of the names begin with "query", and the other three begin with "create", "delete" and "modify". That split lines up with the plugin's description, which says it can read events and tasks, create new items, make basic edits, and delete items from Fantastical for Mac. The shop manager therefore has his answer: the Fantastical plugin is not read-only, since `createCalendarItem`, `modifyCalendarItem` and `deleteCalendarItem` are in its tool set alongside the two query tools.